**Sending turns on a Claude message thread from Java**

A Java service running a long multi-turn loop on the Claude Messages API can avoid resending the full conversation by using message threads, which are in beta. Version 3.2.0 and later of the Java SDK include a helper, so the code doesn't set the `thread` request field itself. The settings are built once with a builder, and afterward a turn is a single call that passes the message text. The entry point is the `thread` method under `client.beta().messages()`.

```java
// Creation
client.beta().messages().thread(ThreadCreateParams.builder()...build())

// One turn
thread.send("...")
```